`computer_batch` and `browser_batch` are the batch tools of the computer-use-best-practices quickstart in anthropics/claude-quickstarts. They let the model chain predictable actions in one turn. Per the README, batching can meaningfully reduce latency and cost on workloads where the model can confidently plan several steps ahead. The demo nudges the model toward it with `BATCH_REMINDER`, which is appended after a lone single-action call.